# Decision guide: three `worktree` choices in Claude Code

Claude Code's `settings.json` has a `worktree` object that shapes the git worktrees, or extra working directories, that it creates. Three questions decide whether the defaults of `baseRef`, `sparsePaths`, and `bgIsolation` fit a repository.

**Should new worktrees match the remote or your local branch?**
For a clean tree equal to the remote, leave `worktree.baseRef` at `"fresh"`, the default, which branches from `origin/<default-branch>`. When the work depends on unpushed commits or feature-branch state, choose `"head"` to branch from the current local `HEAD`. Check where the session runs before relying on `"head"`, because in a linked worktree it means that worktree's `HEAD` and not the main checkout's.

**Does each worktree need the whole tree?**
If so, leave `worktree.sparsePaths` unset, and every worktree gets a full checkout. In a large monorepo, a sparse checkout is faster. Set the key to an array of directory paths relative to the repository root, and git sparse-checkout writes those directories and the root-level files. The list applies to worktrees made by `--worktree`, the `EnterWorktree` tool, isolated subagents, and background sessions. One side effect comes with this choice: git turns on `extensions.worktreeConfig` in the shared `.git/config` of the repository while a sparse worktree exists.

**Are git worktrees practical for this repository at all?**
`worktree.bgIsolation` controls how background sessions isolate their file edits, and its default is `"worktree"`. For a repository where worktrees are impractical, use `"none"`:

```json
{
  "worktree": {
    "bgIsolation": "none"
  }
}
```

Background jobs then make their edits directly in the working copy.